Halfway through linking Claude to his company's document system, an operations lead named Tomás lands on a sign-in screen listing what the service wants to reach. His habit is to click through such screens without reading them.

This screen is the authentication step of adding a Custom Connector, the bridge between Claude and a remote MCP server hosted on the internet. Most remote MCP servers require authentication, commonly through OAuth, API keys, or a username and password. At this step Tomás should review the permissions the server requests, and he should be cautious about granting access to sensitive data or systems. After connecting, he has a further control: in Settings under "Connectors", clicking the connected server lets him enable or disable specific tools, set usage limits, and configure other security parameters, so Claude performs only actions he has explicitly authorized.